**Decision guide: matching a question about credit to the Intuit Credit Karma plugin**

Someone choosing a plugin from the Claude marketplace can compare the question they want answered with what a listing claims. For Intuit Credit Karma, the listing's claims line up with three kinds of question.

**"What is affecting my credit score?"** The listing says the plugin breaks down the key factors behind a user's score. Credit mix, credit age and total accounts are among those it names, together with payment history, new credit inquiries and credit utilization.

**"How am I doing on a particular factor?"** A person who wants to know their standing on credit utilization, for example, is asking about one of the named factors. According to the listing, users can "see how you're rated on each" of the factors in the breakdown.

**"Can this help me work on my credit?"** The listing ties the ratings to a purpose, which is "to help you take action toward improving your credit."

A person whose question fits one of these three can also check the listing's "Tools" heading, which names just one tool for Intuit Credit Karma, `get_credit_factors`. The plugin is added through the "Add to Claude" link on its marketplace page.